**Where the requests and the cursor are in the response**

Code that parses a list of spend limit increase requests from the Claude API receives a JSON object, not a bare array. One top-level field holds the requests as an array of `BetaSpendLimitIncreaseRequest` objects, and the other holds either a string cursor or null. In the response of the beta organization endpoint List Spend Limit Increase Requests (`GET /v1/organizations/spend_limit_increase_requests`), the first is named `data` and the second `next_page`.